Once a flagged version of a skill or plugin is permitted in a Claude Enterprise organization, nobody with access to it sees the block or warning banner any longer. For that reason, the person permitting it should first review that version and trust where it came from. The permission doesn't carry forward, because skill and plugin scanning checks every new version for malicious content afresh. The control that grants this version-specific exception is "Allow anyway."